**One of my MCP servers rejects unauthenticated calls. Should I paste an access token into the prompt for my Claude Managed Agents session so the agent can get in?**

Use a vault instead. In Claude Managed Agents (beta), a vault stores OAuth credentials, and a session (a running instance of your agent) draws on them when its MCP tools require authentication. Create the vault and register the credentials first, then reference it through `vault_ids` in the session create request. The field is spelled `vaultIds` in Java, `vaultIDs` in PHP, `VaultIds` in C# and `VaultIDs` in Go, so watch the capitalization when switching SDKs. Anthropic manages token refresh on your behalf, so your code doesn't need to renew those tokens.